**Our laptops get Claude Code policy from MDM, and we've also set things up in the claude.ai console. Which wins? Do they combine?**

The console wins by rank. Both sources belong to the managed tier, the top of the Claude Code settings hierarchy, and inside that tier server-managed settings (the console, on Teams and Enterprise plans) rank above endpoint-managed settings (MDM profiles, registry policies, or managed settings files). By default they mostly don't combine: Claude Code selects one managed source by rank and reads keys from it. There are per-key exceptions, such as a small set of cross-source lock keys that includes the sandbox allowlist locks. If you want all sources applied, Claude Code offers composing every managed source as an alternative. Use `/status` to see which managed source is active.